**Checking an MCP server's versions and features up front**

A Model Context Protocol (MCP) client may want to know, before sending anything else, which versions a server supports and whether it offers tools, resource subscriptions or prompt templates. Version `2026-07-28` of the protocol provides a request for this, and the server advertises its versions and capabilities in the answer. Clients are permitted to send it ahead of all other requests but are not required to send it. The request is named `server/discover`.